**Formatting files automatically after Claude edits them**

To turn "always run the formatter after editing" into something Claude Code applies itself, put a `PostToolUse` hook in `.claude/settings.json` and match it to the editing tools:

```json
{"hooks": {"PostToolUse": [{"matcher": "Edit|Write", "hooks": [{"type": "command", "command": "f=$(jq -r '.tool_input.file_path') && npx prettier --write --ignore-unknown \"$f\""}]}]}}
```

Verify it by asking Claude to add a badly indented line, using the `Edit` tool, to a file that Prettier formats; the saved file should have its indentation fixed. Changes made through the `Bash` tool skip formatting, because hooks fire solely on tools named in `matcher`.